**Point to the behavior, or doubt the number**

Which cases flipped in the traces? Did the feature being tuned engage more or less often than before? After an eval score on a Claude-powered app moves, answers to questions like these connect the movement to something the app did. With no such link, real progress is no more probable than noise or an artifact of measurement. Building further rounds on that kind of result is called climbing on a gain you can't explain.